A director of engineering at a logistics company has been asked to plan how several hundred programmers will adopt AI tools, and she would like to hear from a much larger organization that has already attempted it. Her calendar leaves no room for a live event. The webinar "Scaling AI Agent Development at Netflix: Production Insights with Claude Sonnet 4.5" fits both needs. It is a technical session on how Netflix scales AI-powered productivity across more than 3,000 developers, and it is presented by Netflix engineering leaders together with Anthropic's Applied AI team. The webinar is offered on demand, so she can watch it whenever she has time. It is listed on claude.com at https://claude.com/resources/webinars/scaling-ai-agent-development-at-netflix.